When a program has to act on what Claude returns, the developer can describe the desired shape of the reply as a JSON schema and send it along with the request. Claude's answer then conforms to that schema. On the Claude API, this capability is called structured outputs, and sorting feedback into categories is one job it handles.